**Moving forward and back through Managed Agents sessions**

Walking through a long list of Claude Managed Agents sessions means handing a cursor from one response to the next request. To advance, copy the response's `next_page` value into the `page` parameter, and stop when that value comes back `null`. To return to earlier results, put `prev_page` in `page` instead; it is `null` when the current page is the first. How many sessions arrive per response depends on `limit`. The endpoint, part of the Managed Agents beta, is `GET /v1/sessions`.